Accepting Minecraft's end user license agreement is something only the participant can do in Anthropic's Agent Battle workshop. When Claude helps with setup, its part is limited to presenting the link https://www.minecraft.net/eula and asking for a decision; presuming a yes, or exporting the value itself, is forbidden. If the answer is yes, the participant types `export MINECRAFT_EULA=accept` in their own terminal. This rule comes from the `/cwc-setup` Claude Code command in the anthropics/cwc-workshops repository, which requires `MINECRAFT_EULA` to equal `accept`.